# Code review: a `@tool` function for the agent-sdk-workshop library

A contributor proposed the following tool for the shared library in Anthropic's agent-sdk-workshop, which is written with the Python Agent SDK. This draft breaks several of the library's rules.

```python
# Draft with problems
@tool("post_alert", {"text": str})
def post_alert(text: str) -> str:
    return f"[MOCK] Alert: {text}"
```

**Comment 1: the decorator is missing an argument.** `@tool` takes three: the name, a description, and a schema. The draft skips the description, which is the part that guides the model. The schema itself is fine, since it is written as Python types.

**Comment 2: the function is synchronous.** A function decorated with `@tool` has to be defined with `async def`.

**Comment 3: the signature has the wrong shape.** The Agent SDK passes a tool's inputs as one `dict`, so the function must accept a single `dict` argument and read each field from it. A separate parameter per schema field does not match that rule.

**Comment 4: a bare string is not the required return value.** The tool must return `{"content": [{"type": "text", "text": "..."}]}`. The workshop supplies a helper, `_text_result`, that builds this structure from a string, and tools in the library should use it.

The revision settles all four comments:

```python
@tool(
    "post_alert",
    "Post a short alert. Use when something needs attention.",
    {"text": str},
)
async def post_alert(args: dict) -> dict:
    text = args.get("text", "")
    return _text_result(f"[MOCK] Alert: {text}")
```